**We manage scheduled deployments as files with `ant apply`. A teammate insists the only way to halt one for a while is to delete its file and prune it. Is that right? And can we see its past runs?**

You don't need to remove it. Scheduled deployments in Claude Managed Agents can be paused, and they have a run history, which covers your second question.

Your teammate's approach does something different. In the `ant` CLI, the `--prune` flag of `ant apply` removes resources that are listed in the `claude-lock.json` lockfile but are no longer declared in a file. That is a removal of the deployment. For a temporary stop, pause the scheduled deployment, and consult its run history to look at earlier runs.